It is the first morning of a new web app project, and Ana, the engineering manager, has both people and AI agents available. She wants to know how to divide the work and what each agent must be given.

Anthropic describes its kickoff pattern in "Building effective human-agent teams" (June 24, 2026). When a project starts, humans chat with the agents to figure out which roles to assign and how humans and agents will work together. Once the jobs are clear, an agent might spin up other agents so that specific tasks go to agents with the right memory and appropriate access. Anthropic stresses that agents need access to all the tools their job requires. Its examples: an agent handling data analysis might need access to BigQuery, and one performing QA might need access to the Playwright MCP.